**Q: What ships with the VideoDB plugin? Just the names, please.**

The VideoDB plugin in the Claude marketplace includes six skills, each described by the kind of request it handles, and seven slash commands that you type.

The skills are `screen-recorder`, `transcribe-video`, `vertical-shorts-and-reels`, `video-clips`, `video-editor` and `video-search`.

The commands are `/clip`, `/find`, `/setup`, `/shorts`, `/subtitles`, `/summarize` and `/transcript`.

Where the listing gives a usage line for a command, it adds the plugin's name as a prefix, as in `/videodb:clip`, `/videodb:find`, `/videodb:shorts`, `/videodb:subtitles`, `/videodb:summarize` and `/videodb:transcript`.